When a shopper asks a product or plan question, any price, availability, or attribute in the answer should be traceable to data the agent was returned, and absent data should be reported as missing, not made up. Checking this belongs to the core-request category of evals, which also takes in simple lookups, multi-constraint requests, and multi-intent messages. Since these requests form most of the traffic, a failure in them touches most sessions, as Anthropic's September 2026 article "A guide to the anatomy of effective commerce agents" explains.